**Q: I've got a call with a company I barely know. What will Anthropic's knowledge-work-plugins sales plugin dig up if I ask it to research them?**

The `account-research` skill handles that. A request such as this one triggers it:

```
Research Acme Corp before my call tomorrow
```

You get a company overview, recent news, the company's likely priorities and its fit against your ICP (ideal customer profile). The skill also checks whether the company is already in your CRM, so you learn if a record exists before the call.